`jq` is the tool to use when a shell script needs fields from a Claude API JSON response. `grep` and `sed` should not be used for this job. A JSON string can hold any character, so parsing it with regular expressions breaks when the content includes quotes, escape sequences or several lines. With a response captured in the shell variable `response`, a `jq` extraction looks like this:

```bash
stop_reason=$(echo "$response" | jq -r '.stop_reason')
```